**`workflows: null` turns dynamic workflows on**

Setting `workflows` to `null` inside an agent's `multiagent` block resets that one setting to its default in Claude Managed Agents (beta). The default is on, so the result is that dynamic workflows, one of the ways an agent hands work to other agents, are enabled. Null doesn't disable them. The general rule is that `null` on a setting inside the block restores that setting's default. In Python, with an SDK `client` and an existing `agent`:

```python
client.beta.agents.update(
    agent.id,
    multiagent={"type": "multiagent_20261001", "workflows": None},
)
```